One way to connect Zoom Video SDK for Web recording events to an app's interface is through two callbacks: `onStatusChange`, called after `currentStatus` is updated on `recording-change`, and `onConsentRequired`, called when `individual-recording-change` has the state 'Ask'.

```javascript
const recordingManager = new RecordingManager(client);
recordingManager.init();

recordingManager.onStatusChange = (status) => {
  updateRecordingUI(status);
};
```

The listeners are set up by `init()`, which also fetches the recording client and reads the starting status with `getCloudRecordingStatus()`. This design is the example `RecordingManager` class from the Zoom plugin's cloud recording guide.